Two situations make a Claude API cost audit pause for the developer's input: a lever lacks the context needed to judge it, or the next step would cost real money, as a paid baseline run does. Neither is resolved by assumption, so the audit is not expected to finish in a single pass. This back-and-forth is built into `/claude-api cost-optimize` and sets it apart from the `prompt-audit` subcommand.